`claude-sonnet-4-6` and `global.anthropic.claude-sonnet-4-6` both name Claude Sonnet 4.6, and the platform decides which one applies. The short form works on the Claude API, Microsoft Foundry, Claude Platform on AWS, and Claude Models on Google Cloud in both its Google managed and Anthropic managed variants. The longer, Bedrock-style form is for Amazon Bedrock, where the model is served from the `bedrock-runtime` endpoint through the InvokeModel and Converse APIs.